**Questions about user profiles in a nightly Claude Message Batches job**

A support product summarizes tickets overnight for many client companies through the Claude API. Each company has a user profile, a record whose `uprof_` ID attributes requests to it. These questions came up while adding attribution.

*Can all companies' tickets stay in one batch?*
No. The `anthropic-user-profile-id` header on a batch applies to all of its requests. Group tickets by company, and submit each group as its own batch with that company's ID.

*The job counts tokens before submitting. Does that call carry the header too?*
Yes. Token counting requests send it just as Messages and batch requests do.

*One older step uses the OpenAI SDK. Is a body field enough?*
It isn't. `/v1/chat/completions` ignores `user_profile_id` in the request body, so OpenAI SDK compatibility requests need the header.

*Why can't we find last night's batch on the Logs page of the Claude Console?*
That page doesn't list batch requests. It covers Messages API requests from the last 30 days on the Claude API and shows a carried ID as **User profile**. Claude Code, Claude Agent SDK and Claude Managed Agents requests are absent from it as well.

*How do we measure what Anthropic received more broadly?*
On the Claude API and Claude Models on Google Cloud (Anthropic managed), request a usage report from the usage endpoint of the Usage and Cost Analytics API. That API is in beta, so look up its beta header and required credentials. Send `group_by[]=user_profile_id` and `limit=1000`, omit `time_bucket_width`, and choose a short, recent range such as one day. Each profile with usage gets a row, and a row with a `null` `user_profile_id` holds usage that named none. Fetch every page, then compare the `null` row's `requests` with the total of all rows.